**`client.organization.plugins.versions.create` and `.list`**

The `client.organization.plugins.versions` resource of the Anthropic TypeScript SDK handles the versions of an organization plugin. `create(pluginID, { ...params })` creates a version and returns a `PluginVersion`, using POST /v1/organizations/plugins/{plugin_id}/versions. `list(pluginID, { ...params })` uses GET on that identical path and returns a `PluginVersionsPageCursor`. Each of these two methods begins its argument list with the plugin ID.

```ts
await client.organization.plugins.versions.create(pluginID, { ...params }); // PluginVersion
await client.organization.plugins.versions.list(pluginID, { ...params });   // PluginVersionsPageCursor
```